**Troubleshooting: problems after adopting `anthropic` Python SDK 1.x**

These entries apply to Python projects that call the Claude API and are moving from SDK 0.x to 1.x.

**Mocked tests no longer intercept SDK requests.** Check whether the suite uses `respx`, `pytest_httpx` (`httpx_mock`), `vcr` or `MockTransport`. Mocking built on patching `httpx` misses the SDK's requests, because 1.x sends them through the fork `httpx2`. The change is silent. Update these tests so that they still check something meaningful.

**Claude API calls have vanished from traces.** The cause is the same. Instrumentation that hooks `httpx` sees nothing of SDK traffic on 1.x. Search for `HTTPXClientInstrumentor` or `opentelemetry.instrumentation.httpx` if you use OpenTelemetry, and for `HttpxIntegration` if you use Sentry.

**`pip` keeps installing a 0.x release.** Look at the interpreter. The minimum for 1.x is Python 3.10, and on 3.9 `pip` continues to resolve the last 0.x release. Old floors hide in manifests, CI config, `tox.ini`, `noxfile.py`, `.python-version` and `Dockerfile`, written as `requires-python`, `python_requires`, `python-version`, `py39` or plain `3.9`.

**A type checker flags imports from the SDK.** Version 1.x renamed or dropped several exports. From `anthropic`, they include `BetaBase64PDFBlockParam`, `READ_MAX_BYTES`, `ProxiesTypes` and `Transport`. From `anthropic._types`, they include `AsyncTransport` and `ProxiesDict`.

**Raw-response code refers to a missing class.** `LegacyAPIResponse`, also found by searching for `_legacy_response`, was removed. Replace the imports and annotations that name it, then go through each place that calls `with_raw_response`.